**Limiting what Claude Code fixes on a watched pull request**

You may want automatic fixes on a pull request for lint and type errors alone, rather than for all CI failures and review comments. Fixing all of them is the default instruction for the cloud session that Claude Code's `/autofix-pr` command spawns. To change it, write your own instructions after the command name:

```
/autofix-pr only fix lint and type errors
```

Access to cloud sessions and the `gh` CLI are both prerequisites.